Staging and production each got their own workspace when a bike-rental app grew, but an older pricing bot stayed in the default workspace. On the team's cost chart, a sizeable slice now has no label.

That slice is the default workspace. The legacy Usage and Cost API gives usage and costs attributed to it a `null` value for `workspace_id`. This holds for the usage endpoint (`/v1/organizations/usage_report/messages`) and for the cost endpoint:

```bash
curl "https://api.anthropic.com/v1/organizations/cost_report?\
starting_at=2025-01-01T00:00:00Z&\
ending_at=2025-01-31T00:00:00Z&\
group_by[]=workspace_id" \
  -H "anthropic-version: 2026-10-21" \
  -H "x-api-key: $ANTHROPIC_ADMIN_KEY"
```

The chart code should map `null` to a label such as "Default workspace" rather than drop the entry. Admin API credentials for a Claude Console organization are required, and keys scoped to one workspace don't work. New integrations should use the Usage and Cost Analytics API (beta).